**Q: What's Oz? And can a run be kicked off from somewhere other than the terminal?**

Oz is Warp's cloud agent orchestration platform, which Anthropic's Warp case study described as recently launched. It lets users start cloud runs of popular coding agents directly from the terminal, and those agents include both the Warp Agent and Claude Code. The terminal is only one way in. Runs on Oz can also be triggered through first-party integrations with Slack, Linear and GitHub, or started programmatically via API or SDK. Once a run is going, customers can use Oz to steer Claude Code agents or Warp Agents in the cloud.